# Account status and administrator email in Claude for Government

Accounts in Claude for Government may or may not be managed by an agency's directory. Directory sync, known as SCIM, can change a managed account's address or turn it off or on. Release 2026.11.24.1 added tools for both kinds of account, along with two new types of email.

For accounts that the directory doesn't manage, the release put **Deactivate** and **Reactivate** in the menu on each card of the **Users** page. An administrator can use them to turn such an account off and later back on.

For changes that come through the directory, the release added notifications. Tenant administrators receive an email when SCIM changes the address of a tenant administrator or of a Primary Owner. They also receive one when SCIM turns a tenant administrator's account off or on. The two triggers cover different roles: the address email covers tenant administrators and Primary Owners, while the off-or-on email names tenant administrators only.

A change in an administrator's status can also affect the sync credentials. When the person who created a SCIM token is no longer an active tenant administrator, the **Identity and access** page marks that token **Needs replacing**. An administrator who learns that a colleague's account was turned off can check that page for tokens the colleague created.

The second new type of email has nothing to do with directory sync. Beginning with release 2026.11.24.1, Anthropic sends administrators messages about service incidents and product updates. The sender on these messages is **Claude for Government**.